Using mobile simulators in Claude Code Desktop, whether a member does it or Claude does it on the member's behalf, is governed by an organization setting. The Claude Compliance API logs a change to it as `claude_code_desktop_mobile_simulators_enabled`. Another setting allows members to have Claude Code watch MCP servers for events and act on those events, and its changes are logged as `claude_code_mcp_events_enabled`. Either entry arrives through `GET /v1/compliance/activities`, under `updates` in a `ClaudeOrganizationSettingsUpdated` activity.